`../macos/references/macos-reference-map.md` is the file that the Zoom plugin for Claude recommends for two jobs on the Zoom Meeting SDK for macOS: API discovery and upgrade drift checks. The recommendation is the last of three practical guidance items in the plugin's pointer file, `skills/meeting-sdk/references/macos.md`, which writes the path in that relative form. The Zoom plugin is part of the `partner-built` folder in Anthropic's `knowledge-work-plugins` repository on GitHub.